Some reports in a real-estate listing tool get marked "done" while the agent's write-up is only half finished. No exception shows in the logs. The code treats the end of its `for await` loop over the session's events as proof that the work is complete.

That assumption doesn't hold for Claude Managed Agents. An event stream opened with `client.beta.sessions.events.stream(session.id)` in the Anthropic TypeScript SDK (a beta-namespace call) can fail, and it can also end with no error at all before the turn is over. A quiet exit from the loop says nothing about the agent's progress.

The client should reconnect until it has actually read a status that ends the turn. That is either `session.status_terminated`, or `session.status_idle` with a `stop_reason.type` other than `requires_action`. The listing tool marks a report finished only after seeing one of these, and opens the stream again otherwise.